`using-workday-design` is one of the five skills in Sana from Workday, the Claude marketplace plugin for using Sana in Claude. It defines the shared look-and-feel for rendering Workday data as a page. Its description says to load it whenever a Sana skill produces a visual artifact, and it gives a snapshot page, a card, and a chart as the examples.